**Q: I've built agents before. Does Agent Battle teach anything about putting tools and prompts together, beyond mining diamonds?**

The README for Anthropic's Agent Battle workshop points to two results that it calls "real lessons about agent composition", without tying them to a specific model version.

The first concerns tools. Attaching the wiki MCP, which the event server hosts, gives the agent a `lookup()` tool. Without a nudge in the prompt, the agent never calls it.

The second concerns starting state. The bot begins with a start_kit inventory, and a from-scratch prompt that ignores that inventory can send the agent crafting things it already has. The README describes both as worth discovering yourself during the workshop.